A survey-analysis product gives its agent shell and file abilities in a cloud sandbox, plus two in-house functions, `fetch_responses` and `save_chart`. The developer writing the Go client has to decide what to register with the helper that executes calls locally.

That helper is the Claude Managed Agents SDK session tool runner, offered in Python, TypeScript and Go. It needs every custom tool that this client answers, so both in-house functions go in.

The shell and file abilities come from the agent toolset, `agent_toolset_20260401`, which includes `bash`, `read`, `write` and `edit`. On a cloud environment, Anthropic runs these on the session's container. The runner must never receive the agent toolset there, because the sandbox's commands would also run on the developer's machine.